**Eval scope for a Claude-powered application**

Eval scope is the portion of a Claude app that a single eval measures, and the right portion is one flow. An eval here means a set of inputs, a runner that sends each input through the app, and a way to grade each output. Stretching all of that over every flow produces the "grand unified eval", a known failure mode. An app with six flows calls for six separate evals, and only the one needed right now gets built.